Vault credentials of type `environment_variable` aren't accepted by a self-hosted Claude Managed Agents server in its default configuration. Accepting them goes together with working with the egress gateway, and one switch, `false` by default, controls both. The same switch must be on before any other `egress.*` setting is used, or the server won't start. Turn it on with `egress.gateway_enabled: true`; the matching environment variable is `CMA_EGRESS__GATEWAY_ENABLED`.